Drivers read a parking garage's Claude-written entrance messages through a windscreen, so the developer tracks a wordiness score and celebrates when it drops. Alongside it sits a clarity score that ought to climb. After each eval run, the developer reminds teammates to read the wordiness colours backwards.

The hillclimb report can colour both correctly. Each metric in `state.json` (schema `hillclimb/v2`) takes an optional `better` field that drives delta colouring, meaning the colour given to a change in score. It accepts `"higher"` or `"lower"`, and `"higher"` applies when the field is left out.

```json
"metrics": [
  { "id": "clarity", "kind": "float" },
  { "id": "wordiness", "kind": "float", "better": "lower" }
]
```

Direction is set per metric, so clarity keeps the default while wordiness is marked `"lower"`.